Mei runs operations for a small e-learning company. She can use a terminal but would prefer to be walked through setting up a daily error report rather than run each step from a checklist.

The Sentry triage quickstart for Claude Managed Agents offers a guided path:

```bash
cd managed-agents/sentry
./start.sh
```

The script installs or updates Sentry's Agent Plugin for Claude Code at project scope, a choice recorded in `.claude/settings.json`, and then starts Claude with the repository's walkthrough. From there the guide provisions the resources, creates the schedule, runs the agent once and downloads the report, `TRIAGE_REPORT.md`. At the end it asks whether to leave the schedule active, so Mei can decide after reading the first report whether the weekday runs should continue.